A platform engineer at an online auction site is drafting firewall rules before installing the Claude Enterprise MCP tunnel stack with Helm. The cluster denies all outbound connections by default, and the engineer's draft covers only the tunnel pods.

The draft is incomplete. The chart's `networkPolicy.egress` values limit the tunnel pods' egress, but under default-deny egress you also write your own rules for the chart's other pods. Select them by their `app.kubernetes.io/component` label:

- Pods labeled `setup` need DNS and the Kubernetes API server. They also need either `api.anthropic.com` on port 443 or, where traffic leaves through one, your forward proxy.
- Pods labeled `cert-renew` need DNS and the Kubernetes API server.

The auction site has no forward proxy, so its `setup` rule allows `api.anthropic.com` on port 443 directly, while its `cert-renew` rule lists only the two connections above.